To add an Ory Network integration, such as an Action webhook handler, to an application you own, the Ory Agent Plugin for Claude Code offers a dedicated skill. It builds on the ory/integrates template patterns and is named ory-build-integration. Contributing an integration to Ory's public repository is a separate job, handled by the plugin's ory-contribute-integration skill.